One server has been sitting idle at an airline-catering company since a developer took it out of service to make room for a certificate migration. It used to help carry Claude's calls to the meal-planning server, and he wants to know when it can return and what it should attach to.

In a certificate option change for an MCP tunnel in Claude Enterprise, an added host gets removed for one of two reasons: to stay within three tunnel clients (pods and hosts), or to allow the first install to be removed early. Hosts removed for either reason come back the same way.

The condition is that the second install has passed the setup page's tool call test. Once it has, and the first install has been removed, he adds each removed host again and uses the second install as its first host.